# Tutorial: from a tool list to a running session with `ant`

`ant` is the command-line tool for the Claude API. Agents and sessions are beta resources, so their commands start with `beta:`, and the CLI adds the matching `anthropic-beta` header for you.

**Step 1: describe the tools.** `--tool` is a repeatable flag. Every occurrence adds one element to the array, so two occurrences give the agent two tools. `--event` accumulates the same way.

```bash
ant beta:agents create \
  --name "Research Agent" \
  --model '{id: claude-opus-5-6}' \
  --tool '{type: agent_toolset_20260401}' \
  --tool '{type: custom, name: search_docs, description: Search the documentation, input_schema: {type: object, properties: {query: {type: string}}}}'
```

**Step 2: keep the new ID.** When a script creates an agent, it usually needs the identifier afterward. `--transform id` picks out that field, and `--raw-output` prints it without JSON quotes.

```bash
AGENT_ID=$(ant beta:agents create \
  --name "My Agent" \
  --model '{id: claude-opus-5-6}' \
  --transform id --raw-output)
```

Don't substitute `--format raw` here. That option prints the raw JSON bytes of the response body and doesn't auto-paginate, and on a list endpoint it runs `--transform` against the pagination envelope instead of each item. Stripping quotes from a string, as `jq -r` does, is the job of `--raw-output`.

**Step 3: open a session on one version of an agent.** The `--agent` value is structured and holds a type, an ID and a version. The environment ID and the title are scalars.

```bash
ant beta:sessions create \
  --agent '{type: agent, id: agent_011CYm1BLqPXpQRk5khsSXrs, version: 1}' \
  --environment-id env_01595EKxaaTTGwwY3kyXdtbs \
  --title "CLI docs test session"
```

The braces in these steps use the relaxed YAML-like syntax, in which keys are unquoted and quotes around strings are optional. Strict JSON is accepted in the same positions.